A logistics planner is preparing for a transfer to Lisbon and wants his spoken practice sessions with Claude to be in Portuguese, on his phone during the commute and on his laptop at home. Claude's voice mode has its own language setting, and the path to it depends on the device.

On mobile, he goes to Settings > Voice and dictation, then taps "Language" under Voice mode.

On the web and Claude Desktop, he opens Settings > Capabilities and finds Voice > Spoken language. If Voice doesn't appear on that screen, he goes to Settings > General and then Voice > Language.

Portuguese is among the languages that voice mode supports on all plans. Like every supported language other than English, it is in beta.